**`recordings_list` and `get_recording_resource`: observed scope errors**

`recordings_list` and `get_recording_resource`, two Zoom MCP tools for cloud recordings, reported different missing scopes (token permissions) in testing, according to the MCP error reference of the partner-built Zoom plugin. The error from `recordings_list` named `cloud_recording:read:list_user_recordings` or its admin/master variants. The error from `get_recording_resource` named `cloud_recording:read:content`.